**Q: Claude and I brainstormed five experiments, and I asked which one to begin with. It gave me a clear pick. Any reason not to just go with it?**

A: There is one: you cannot yet see what the pick rests on. Claude Academy's AI Fluency for Scientists (beta) has learners try this prompt:

```
Of the experiments we brainstormed, which is the best to start with?
```

The course, which names no model version, explains that the reply is the likeliest answer, like the 7 an AI often gives when asked for a random number between 1 and 10. It depends on hidden assumptions, and some may be wrong for you. Follow up by asking Claude for an editable prioritization model that lists its assumptions.